Between client visits, an account manager thumbs out one-line requests to an AI agent, and the requests leave out most of what matters.

Rakuten dealt with this problem through voice. In an interview with Anthropic about Claude Managed Agents, Yusuke Kaji, Rakuten's General Manager of AI for Business, observed that information density tends to be sparse in written communication. Rakuten therefore supported mobile natively. Employees speak to agents, which captures more detail about the problem to be solved, and they assign tasks on the go. Kaji found this especially encouraging because Rakuten has a mobile communications business, Rakuten Mobile. In his words, "We democratized the telecom industry, and now, using this mobile network, we can democratize innovation with AI agents."